**`metadata` on an agent update**

The `metadata` field of an agent in Claude Managed Agents (beta, header `managed-agents-2026-04-01`) is merged at the key level when the agent is updated. Keys in the request are added or updated, keys absent from the request are preserved, and a key whose value is `null` is deleted. This Python call, with an SDK `client` and an existing `agent`, deletes the `team` key and leaves every other key in place:

```python
client.beta.agents.update(agent.id, metadata={"team": None})
```